**An exported auth token goes unused in a Terraform run**

You export a token for the Anthropic Terraform provider, but the run authenticates with an API key. This happens when the shell holds both kinds of credential and the provider block names none (`profile`, `api_key` and `auth_token` are all absent). The search ends at its first match, and `ANTHROPIC_API_KEY` sits one step ahead of `ANTHROPIC_AUTH_TOKEN`. Unset the key variable and the token is next in line. While either one is set, the provider doesn't reach the options below them: the `ANTHROPIC_PROFILE` profile, then the federation environment variables, then the active profile.